**Q: So if I'm reading Anthropic's discernment-nudge skill right, any time Claude states a historical or factual claim it has to add its follow-up questions?**

No, only some claims qualify. The skill, in the anthropics/skills repository, tells Claude to add the follow-up questions (the "nudge") after factual or historical claims the user looks likely to act on or repeat somewhere that matters, such as a decision, a report or a claim they will pass along. Claims someone is reading purely to understand a topic don't need it. There is one refinement: questions people typically ask when weighing whether to try something themselves, like a diet, a supplement or a treatment, still count as actable even if the user never says they plan to try it.